**Inspecting a remote HTTP MCP server**

Some Model Context Protocol (MCP) servers are reached at an address such as `https://api.example.com/mcp` instead of being launched by a local command. To test one, give the MCP Inspector the address and name the HTTP transport:

```bash
npx @modelcontextprotocol/inspector --server-url https://api.example.com/mcp --transport http
```

The two flags involved are `--transport http`, which sets the transport, and `--server-url`, which carries the remote server's URL.